**I want a code reviewer in Claude Code that can't edit files. Is "don't edit" in the prompt enough?**

A prompt only requests it. Create a custom subagent with read-only tools, and Claude Code enforces the limit. Save this as `.claude/agents/reviewer.md`:

```markdown
---
name: reviewer
description: Reviews changed files against the spec they were built from. Use after implementing a feature, before opening the PR.
tools: Read, Grep, Glob
---
You're reviewing code you didn't write. Compare the changed files against the spec you're given,
check that every requirement is implemented and the listed edge cases have tests,
and report only the gaps that affect correctness. Skip style.
```

With only `Read`, `Grep` and `Glob`, it can't edit anything. Then prompt `have the reviewer compare the rate limiter against SPEC.md`. The gaps return to your session, where Claude can fix them.